Dmitri looks after a shared Linux build machine and wrote a background service that launches his team's Claude Code server at boot. The service dies immediately, and its log shows that a yes-or-no question got no reply.

The command is `claude remote-control`, which starts Claude Code's Remote Control server. On its first run it asks "Enable Remote Control?", and in a script or service, standard input ends before anyone can answer. Claude Code prints:

```text
Remote Control did not start: "Enable Remote Control?" got no answer. Run `claude remote-control` at a terminal and answer y once; it won't ask again.
```

Dmitri opens a terminal as the same user that the service runs as, runs `claude remote-control` once, and answers `y`. The question isn't asked again, so he can restart the service.